**Q: I listed my Managed Agents sessions on Bedrock and there's no `metadata`, no `stats`, and my S3 mounts aren't showing. Did I lose them?**

The list simply doesn't carry those fields. In Claude Managed Agents on Amazon Bedrock (beta), GET `/anthropic/v1/sessions` returns `BetaManagedAgentsBedrockSessionListItem` objects, a reduced form of a session with a limited set of fields. Of a session's resources, a list entry shows only the memory stores, and each appears as its type tag plus two IDs. To read the other fields, such as `metadata`, `stats`, the full `agent` and every resource in full, retrieve the session by its `id`:

```
GET /anthropic/v1/sessions/{session_id}
```